Possession is enough to impersonate an agent in self-hosted Claude Managed Agents. Whoever has the signed JWT that names an agent can act as that agent at the token's audience, the receiver it was issued for, for as long as the token is unexpired. Trust in an MCP server's operator therefore has to come before any token goes to that server. The setting that restricts the destinations is `urls`, a list of MCP server URL prefixes under each `audience` entry in the `agent_identity` section of the server's settings file.